**Q: I've got my meeting number sorted for a Zoom Meeting SDK app, but the meeting also has a passcode. Where does that go, and how would I look it up?**

The passcode goes in `ZOOM_MEETING_PASSWORD`. The variable's name says "password", but the Meeting SDK environment-variables reference in the Zoom plugin for Claude (Anthropic's knowledge-work-plugins repository) describes its purpose as the meeting passcode.

You can take the value from the meeting invite details or from the Meetings API. The reference marks this `.env` key as "Conditional", so it is not in the always-required group with `ZOOM_SDK_KEY` and `ZOOM_SDK_SECRET`. It is also distinct from `ZOOM_MEETING_NUMBER`, which identifies the meeting to join or start.